`control_failed`, shown as Failed, is the claude.ai Security posture attestation value stating that a control is not in place. An attestation is a person's recorded statement about a control, which is one recommended setting or practice. It always takes one of three values. The other two are `accepted_risk` (Accepted risk), which also says that the control is not in place but adds that the organization accepts the risk, and `completed` (Completed), which says that the control is in place.